A game studio's tool has an agent write quest dialogue to a style checklist. The developer's code marks the job done at the first grading verdict, and writers sometimes receive drafts the agent is still rewriting.

The fix is to branch on the verdict. In Claude Managed Agents (beta, header `managed-agents-2026-04-01`), a session with an outcome is scored by a grader against a rubric, and each `span.outcome_evaluation_end` event has a `result` with one of five values: `satisfied`, `needs_revision`, `max_iterations_reached`, `failed` or `interrupted`.

His bug comes from `needs_revision`, which means the agent is beginning a new iteration cycle, so the handler should keep listening. With `satisfied`, the rubric is met and the session moves to `idle`; that is the value to report as success. The remaining three cover an exhausted iteration limit, a rubric that doesn't apply to the deliverables, and an interrupted session.